Research in Claude can do things like compare business competitors, update outdated internal documents with info from the web, and help a user prioritize or action items from their calendar and email. The list is not exhaustive. The feature works by synthesizing information from multiple sources across the web and the user's integrations, meaning the services connected to Claude.